# Worked Example: A Housing Clinic Student Practices with "Maria"

The `ramp` onboarding skill in the legal-clinic plugin of Anthropic's anthropics/claude-for-legal repository has new law clinic students practice on a fake client with real tools, in a low-stakes setting. The hypothetical is chosen to fit the clinic's practice area. For a housing clinic the skill offers this one:

> "Maria got a 3-day notice to quit last Tuesday. She's two months behind on rent after losing her job. The apartment has had a broken heater since November. She has two kids."

**Exercise 1: the intake.** The student runs `/client-intake`, the command for client interviews, which yields a formatted case summary with issues spotted, conflict flags and triage. Claude answers as Maria would. The student then examines the summary to see which issues it spotted and whether it caught the habitability defense. The debrief has three subjects: what the intake picked up, what the student should have probed more deeply, and what gets flagged for the professor.

**Exercise 2: the draft.** The `/draft [doc type]` command fills a practice-area template from case notes to make a first draft of a common document, as a starting point and not a final product. Using Maria's intake, the student runs:

```
/draft eviction-answer
```

Three questions follow: what is right about the draft, what is wrong, and what the student would change before showing it to the professor. According to the skill, the draft is competent but not final, and the exercise teaches the student to read critically instead of accepting it.

Both exercises apply the terms set in the skill's opening script. Generated material is never the final answer; the student analyzes, the professor reviews under the clinic's supervision style, and the tool handles formatting and first drafts so that student time is spent on lawyering.